Approvals in Claude govern actions taken in connected tools. Depending on your permission setting, Claude asks for your approval before it does something like saving a draft or changing a record through a connector, the link that gives Claude access to a tool such as HubSpot. Scheduled tasks are a separate case: they have their own approval mode, and a new one may be set to act without asking. After creating a scheduled task, open it and check which mode it has.